Access Transparency involves two separate delays on Claude Platform. The first comes at activation: the feature, which logs views of your data by people at Anthropic, starts recording within 2 hours after it turns on. The second applies to each record: an `anthropic_access` event can arrive in your Compliance API Activity Feed up to 2 business days after the access that it describes. The 2 business day figure also applies on Claude Platform on AWS.